**Getting two plugin marketplaces installed side by side in Claude Desktop**

If two distinct plugin marketplaces carry the same name, Claude Desktop installs just one of them. An admin who distributes several marketplaces to Claude Desktop 3P users with the Enterprise Admin Console, whether organization-wide or through a group's permission policy, avoids the collision by making the names unique. The value to change is `name`, found in each marketplace's `marketplace.json` file.